**Getting ungrouped daily cost totals with one parameter**

Daily buckets with no breakdown are what the legacy Claude Enterprise cost report returns when a request names only where the range begins. The bucket size, `bucket_width`, defaults to `1d`, and grouping stays off unless `group_by[]` is sent. In curl, `-G` turns the `-d` value into a query parameter:

```bash
curl -G https://api.anthropic.com/v1/organizations/analytics/cost_report \
    -H "Authorization: Bearer $ANTHROPIC_API_KEY" \
    -d 'starting_at=2026-09-01T00:00:00Z'
```

The single parameter is `starting_at`, an RFC 3339 timestamp that includes a timezone. This Claude API endpoint, `GET /v1/organizations/analytics/cost_report`, needs a `read:analytics` key; `GET /v1/organizations/analytics/cost` replaces it for new integrations.